**What does supplier-bid.md in the claude-for-manufacturing plugin actually define?**

It defines a handoff contract, which is the shape that one skill emits and another consumes. The file is `shared/contracts/supplier-bid.md` in the claude-for-manufacturing plugin, part of the anthropics/claude-plugins-official repository on GitHub, and it is at contract version 1. Despite the file name, it covers two records. The first is the supplier bid, which holds what one supplier sent back. The second is the selection record, which holds the buyer's decision. Each of the two is written whole at its own emit time: the bid when it is ingested, and the selection record when the buyer states a decision.